A real estate agent has seen posts that tell readers to leave one word in the comments to get a free guide. Some of his contacts would sooner write to him privately, and he wants to know whether one tool covers both habits across his accounts.

The `comment-to-dm` component of the Chatamatic plugin for Claude is meant for this. Its description says it sets up comment-to-DM and keyword DM campaigns with Chatamatic on Instagram, Facebook, WhatsApp, Threads and LinkedIn. DM means direct message. A campaign is triggered when someone comments, DMs or messages a keyword, so public comments and private messages both count.

The description gives an example of the prompt a campaign owner posts: "Comment GUIDE and I'll send you…". In that wording GUIDE is the keyword. The agent can post a similar line, and Chatamatic sends his link, freebie or lead magnet to those who use the keyword.